An office coordinator enters supply requests through a clunky internal web form. She can finish one in two minutes, yet every attempt to write out the steps ends up missing a click. Showing someone would be far easier than describing it.

In the classic side panel of Claude in Chrome, the browser extension for paid plan users, she can teach Claude by demonstration. She clicks the cursor icon in the menu bar, or types `/` in the chat bar, and selects "Record workflow". Then she performs the task, clicking, typing and narrating, while Claude watches her screen and listens to her voice.

When she finishes, Claude generates a shortcut, a saved and repeatable workflow with three parts: a name, a prompt describing what she did, and the starting URL. Recording a workflow this way is a feature of the classic side panel.